**I always assumed one MCP session equals one chat conversation. Wasn't that the rule?**

It wasn't. SEP-2567, the Model Context Protocol proposal created on 2026-03-11 that removed sessions, pointed out that the MCP spec of that time never said when a session begins or when it ends. The boundary was left to the host application, meaning the app that runs the MCP client. Deployed clients made very different choices, and SEP-2567 reported that few of them tied a session to a conversation. A server written on the assumption of "one session, one chat" was relying on behavior that the protocol never promised and that most clients did not provide.